A yoga instructor once received design previews that turned into broken image boxes minutes later, and another that showed green hills where her studio photo belonged. She wants to avoid both.

The canva-creator skill in Anthropic's small-business plugin has two gates for these problems. Claude always exports each design to a permanent PNG before presenting it, because a successful Canva job does not mean the design rendered correctly. The export uses `POST /v1/exports` with `format.type: "png"`, or the Canva MCP tool `export-design`, and Claude then looks at the image and rejects placeholders. Claude also never embeds `design.canva.ai` URLs in messages, since those thumbnails expire within minutes. Permanent export URLs, such as those on `export-download.canva.com`, do not expire.